**Code review: a hand-written tool-result clearer for a Claude API agent (Python)**

Submitted code:

```python
def demo_clear_tool_results(messages: list[dict], keep: int = 3) -> int:
    positions: list[tuple[int, int]] = []
    for mi, msg in enumerate(messages):
        if msg.get("role") != "user" or not isinstance(msg.get("content"), list):
            continue
        for bi, block in enumerate(msg["content"]):
            if isinstance(block, dict) and block.get("type") == "tool_result":
                positions.append((mi, bi))
    to_clear = positions[:-keep] if keep > 0 else positions
    for mi, bi in to_clear:
        messages[mi]["content"][bi]["content"] = "[cleared to save context]"
    return len(to_clear)
```

**What it gets right.** The function captures the core of tool-result clearing. It scans the messages for `tool_result` blocks (the outputs of tool calls) and overwrites every one except the latest `keep` with a short placeholder. The `tool_use` blocks are untouched, so the model still sees that each call was made and which input it carried, while the large response body is removed.

**What is missing.**
- It counts no tokens and has no automatic trigger.
- It does not enforce the `tool_use`/`tool_result` pairing invariants.
- It cannot exclude particular tools.
- The model gets no awareness that clearing took place.

**Requested change.** Replace it with the Claude API's native `clear_tool_uses_20250919` context edit, sent with `betas=["context-management-2025-06-27"]`:

```python
context_management={
    "edits": [{
        "type": "clear_tool_uses_20250919",
        "trigger": {"type": "input_tokens", "value": 30_000},
        "keep": {"type": "tool_uses", "value": 4},
        "clear_at_least": {"type": "input_tokens", "value": 10_000},
    }]
}
```

The server then counts tokens, decides when to fire and preserves block pairing. Specific tools can be exempted, which helps when the memory tool is also active. The function's return value has a replacement too: whenever the edit fires, `context_management.applied_edits` in the response reports how many tool uses were cleared and how many tokens were freed.